**How many availability statuses can a Claude feature have on a given platform, and what does each mean?**

There are four. GA, written "Yes", means the feature is generally available on that platform. Beta means it is offered there as a beta, as compaction and context editing are. "No" means not supported, as with message threads on Amazon Bedrock and Vertex AI. The fourth is "unconfirmed", which marks a feature that had not been verified either way when the availability information was written. Keep those last two apart in your planning: "not supported" is a definite answer, while "unconfirmed" records that no answer was established. Token counting for Claude Fable 5.2 and Claude Mythos 5.2 on Amazon Bedrock is an example of an unconfirmed feature.